The Chatbot API path, called the bot type, takes a few steps in the Zoom plugin's Team Chat get-started guide (Anthropic's knowledge-work-plugins repository). The integration gets a token via `grant_type=client_credentials`, sending that request to `https://zoom.us/oauth/token`. It then calls `POST /v2/im/chat/messages` to send messages in Zoom Team Chat. It also adds a webhook endpoint for interactive events. Related files named in the guide are `examples/chatbot-setup.md`, `concepts/webhooks.md` and `references/message-cards.md`.